An R² above 0.8 is typical for the relationship between total counts and detected genes per cell in single-cell RNA-seq data, where a strong positive correlation is expected. Cells that fall away from that trend may be outliers. Those with a high mitochondrial percentage (MT%) often gather where both counts and genes are low. All three patterns are read from the counts vs genes scatter plot, colored by MT%, described in `scverse_qc_guidelines.md` in the single-cell-rna-qc skill of Anthropic's bio-research plugin.